**Files you added to a project yourself**

On a new device, files that you added to a project appear as a folder in the project page's **Folder** row, with no listing under **Files**. They made the move because the app, in version 20.3155.0 or later, stores them in a folder directly inside **Projects** (default `~/Claude/Projects`). Location matters for chosen folders too. A project created in 19.9903.0 or later has no folders beyond the ones you pick, so one you picked must be directly inside **Projects** for its files to move. Both behaviors belong to the export in Claude Desktop on third-party (3P).